Every night, a warehouse's inventory job should have Claude reconcile stock counts. The developer writing it is unsure which API calls belong in the nightly job and which happen only when the system is first set up.

Claude Managed Agents, currently in beta, has a mandatory order: agent once, session every run. An agent is the saved configuration (model, system prompt, tools), and a session is one run that uses it. Every session references a `/v1/agents` object that was created beforehand.

1. One time only, call `POST /v1/agents` and store the returned ID.
2. Each night, call `POST /v1/sessions` and pass that ID in the `agent` field, for example `agent: "agent_abc123"`.

After a year of reconciliations, the warehouse has started hundreds of sessions against a single agent. The nightly job never creates an agent; it loads the stored ID and reuses it.